**Some of our Anthropic RBAC groups were made by hand and others came from our identity provider. Can Terraform tell me which is which?**

It can, through the `source_type` attribute of the `anthropic_beta_rbac_group` data source in the Anthropic Terraform provider. This read-only String records how the RBAC (role-based access control) Group was created, and it has two available values. `"direct"` marks a group that was created directly, for example in the organization's admin settings. `"scim"` marks a group that was provisioned by the identity provider. Your hand-made groups should therefore show `"direct"`, and the ones provisioned by the identity provider should show `"scim"`.